On a read, `404` from the Admin API `desktop_config` endpoint can simply mean that no Claude Desktop configuration has been saved yet. This request returns that status until one exists:

```bash
curl -sS --fail-with-body https://api.anthropic.com/v1/organizations/desktop_config \
  -H "x-api-key: $ANTHROPIC_ADMIN_KEY" \
  -H "anthropic-version: 2023-06-01"
```

That cause applies to reads only. A missing `x-api-key` header, a malformed key, or a key created in an organization other than the Claude Desktop deployment's also returns `404`.